Fuel iX began as TELUS's internal generative AI platform and later became a product for others. Following its success inside the company, TELUS made it available to customers as well. According to Anthropic's customer story, TELUS offers Fuel iX to businesses of all sizes, giving them access to models such as Anthropic's Claude, as part of its work to drive AI adoption across Canada.